A museum's audio-guide team discovers that an admin token leaked in a build log last month. Network restrictions for Claude weren't switched on yet, so they figure nothing could have been tampered with, and they plan to switch them on tomorrow.

The stored list could still have been edited. While an organization's IP allowlist is off, a stolen credential that can replace the list can change it from any address. Those ranges apply as soon as someone turns the allowlist on.

The team should review every range first. The Admin API's IP allowlist endpoint (beta, header `admin-ip-allowlist-2026-10-22`, which the SDK sends) returns the list in the Python SDK:

```python
client = anthropic.Anthropic()

allowlist = client.beta.organization.ip_allowlist.retrieve()
print(f"ranges: {', '.join(allowlist.ip_ranges)}")
```

The API can't turn the allowlist on. An admin or owner does that in settings, after the review.